# How to estimate a Claude API latency project before spending anything

Part of the `/claude-api latency-optimize` workflow happens with no billed requests at all. These steps produce a plan that a user can approve or decline.

1. **Collect token counts.** Take them from the application's logs, or from its code. Reading either is unbilled.
2. **Fetch live pages.** Retrieve current pricing and the documentation for each lever (a candidate latency change) in one batch while reading the code. Confirm availability, parameters, limits and price there before stating them.
3. **Price the timing runs.** Live measurement is charged, so combine the counts with the pricing to get an expected cost. Mark it "estimated".
4. **Separate the paid levers.** Flag fast mode, pre-warming, keep-alives, hedged requests, concurrent subagents, a longer cache duration, a larger model and a higher effort level, since each can raise the cost of a task.
5. **Size what has no numbers.** A change whose figures could not be obtained is rated largest, medium or small. Seconds come only from timing.
6. **Note the second wait.** If the goal is whole-task time and the user also watches time to first visible output, record that a candidate should not make the latter worse than it is today, unless the user says otherwise.
7. **Request one budget.** Offer the spend in a single plain sentence at the end of the reply. One approval covers the planned set of runs.

If the user approves, start with the cheapest run able to answer the question. If they decline or stay silent, send nothing billed and deliver the estimates.